An FP&A analyst spends too much of her week copying between tabs, fixing pivot tables and reformatting charts. With the February 5, 2026 update that brought Claude Opus 4.6 to Claude in Excel, Anthropic made the product better at planning and clarifying assumptions with users, especially as tasks get more complex. It added support for pivot table editing, chart modifications, conditional formatting, sorting and filtering, data validation, and finance-grade formatting. Two usability changes came with it: auto-compaction for long conversations and drag-and-drop support for multiple files. Anthropic said these mean much less copying and pasting between tabs, so she can work with Claude on anything from financial models to client-ready workbooks in one place.